**Fetching one Anthropic review notice from the command line**

With a notice ID of the form `rvn_...` in `NOTICE_ID`, and an Admin API key holding the `read:compliance_review_cases` scope in `ANTHROPIC_API_KEY`, a single curl command retrieves the message that Anthropic sent to the organization:

```bash
curl https://api.anthropic.com/v1/compliance/review/notices/$NOTICE_ID \
    -H 'anthropic-version: 2026-10-21' \
    -H "Authorization: Bearer $ANTHROPIC_API_KEY"
```

The command sets `anthropic-version` to `2026-10-21` and passes the key after `Bearer`. It targets the Claude API's beta Compliance endpoint named Get Review Notice.